Claude Fable 5.2 and Claude Mythos 5.2 conversations lose their reasoning for a request that is routed to an earlier-released model, for example Claude Fable 5.1, Claude Opus 5.5 or a refusal-fallback model. The Claude API leaves their `thinking` blocks out of that call and returns 200 whether `prefix_mismatch_behavior` is `"error"` or `"drop_block"`. With the beta header on, each drop is reported like this:

```
{"type": "thinking_dropped", "reason": "model_binding_mismatch", "path": ...}
```

Claude Opus 5.6, by contrast, does read blocks from both models.